With the testing finished on a job-posting rewriter, its developer has timings for many mixes of settings and a blank document. The open question is where each piece of the Claude API speed study belongs.

The report of a measured latency search, in which many changes are weighed on an eval, follows the latency-optimization guide's "What to hand back" skeleton, with two slots filled in a set way. Under the results goes a plot or table of every configuration, a configuration being one combination of model, effort and thinking. For what was tried, the report uses the options table, which has one row per lever looked at, with its status, result and note. The skeleton is then extended with two added sections: "the rules written beforehand" and "combinations by configurations".